`IMeetingService` is the access point for the feature controllers of the Zoom Windows Meeting SDK, each controller being the object that operates one meeting feature such as audio or chat. The Zoom plugin's architecture guide, in Anthropic's knowledge-work-plugins repository, says that 35+ of these controllers are available through it. The guide heads its list of getter methods "35 controllers as of SDK v6.7.2" and ends the list by noting that more will come in future versions.